**How can Python code tell that Claude turned down a ticket, and at what point should it look?**

Inspect `stop_reason` on the message that the Claude API returns. The value `"refusal"` means Claude declined the request. Run that test right after the call and before reading any text, because a declined response has no complete text for your parser to work on. The deployment example in Anthropic's ticket routing guide, written with the Python SDK, raises an error at that spot:

```python
message = client.messages.create(
    model="claude-haiku-5-5",
    max_tokens=2048,
    output_config={"effort": "low"},
    messages=[{"role": "user", "content": classification_prompt}],
    stream=False,
)
if message.stop_reason == "refusal":
    raise RuntimeError("Claude declined to classify this ticket.")
```

The lines that read `message.content` and extract the summary and category come after this check, so a declined ticket never reaches them.